`mcp__claude-in-chrome__navigate` and `get_page_text` are the two tools that the state Medicaid policy crawl uses to open and read each state's policy index page in Chrome. The crawl belongs to the fraud-detection skill of Anthropic's healthcare plugin, and its instructions in `CRAWL.md` give the reason for using a browser: curl often gets 403 errors on state sites.